**`message_stop` and `tool_use`: conditions for running streamed calls**

`message_stop` and the stop reason `tool_use` together tell you that streamed strict tool calls in the Claude API can be run. Strict tools are those with `strict: true`, which enforces a JSON Schema on their inputs. Run a response's calls only if the stream ends with `message_stop` and the stop reason is `tool_use`. After any other stop, or after an `error` event, the last call might be incomplete, and even a closed block isn't safe to run.